**Why does ncr-writeup pull measurements from the quality export when we already have a consolidated workbook?**

Because a nonconformance report (NCR) quotes the condition as measured. The ncr-writeup skill in Anthropic's Claude for Manufacturing plugin wants the value the gage wrote and not the normalized one, so it takes inspection measurements from the quality system export, a CSV or XLSX file in the Microsoft 365 folder. Its example of an as-measured condition is "hole diameter 0.512 in." The consolidated dataset still has a job. Everything about identity comes from it: which work order, which lot, and where the parts are.